The value `720h` for `--renew-before` equals 30 days. Passed to `setup renew-cert`, which reissues the server certificate of an MCP tunnel on Claude Platform (research preview), it makes the command a no-op as long as more than 30 days of validity remain. That makes it safe to run on a fixed schedule. Without the flag, the default of `0` renews on every run.

```bash
docker compose run --rm setup renew-cert \
  --output dir:/path \
  --renew-before=720h
```